`mv agent-identity compose/agent-identity` moves the agent identity signing key directory into the `compose` directory, and it applies when the self-hosted Claude Managed Agents archive has one. The next edit is in `docker-compose.yml`: delete the `cma-server` service's `volumes: *server_mounts` line and uncomment the `volumes:` block beneath it. From then on, the `cma-server` service doesn't read the `x-server-mounts` list, so any change you made to that list has to be made in the uncommented block too.